**An application allowlist rejects the Windows installer**

At a logistics firm, the endpoint team controls which programs may run on Windows PCs. A newer Claude Desktop installer is refused on the machines whose rule names one exact signing certificate, while machines that trust the software's publisher install it normally.

The cause is a certificate renewal. Claude Desktop v2.37337.1 (2026-10-13) changed the certificate that signs the Windows app and its installer to a renewed one from the same publisher. Rules that allow Claude by publisher were unaffected. Rules that pin the certificate itself need the new certificate added beside the old one, so the team keeps both in the rule.

The bundled Claude Code helper (`claude.exe`) moved to the same renewed certificate in v2.42304.0 (2026-10-15), so rules that hold the certificate for that file need the addition as well.